N26 uses Claude to handle chargeback requests. As Anthropic's customer story about the bank describes it, Claude translates the documentation, analyzes the claims and recommends decisions on complex cases that have multiple verification requirements. Carolina Tavares, Lead Product Manager at N26, said of this work: "Claude was able to identify some details that the human eye missed."